The Crossbeam MCP Server is the component through which Claude reaches a user's Crossbeam data. According to Crossbeam's listing in the Claude marketplace, the server lets Claude securely access the user's partner and account data. Three things it surfaces are named in that listing: overlaps, partner activity and warm paths, all shown directly in chat.